**Briefing: Anthropic's webinar "Scaling Claude with Cost Controls"**

"Scaling Claude with Cost Controls" is a webinar from Anthropic about the cost controls in Claude Enterprise. It runs 45 minutes and is available on demand. The featured speaker is Mark Dominguez, who works in Customer Success at Anthropic. Anthropic describes it as a practical session that demos important settings throughout and discusses how to think about deploying Claude across an organization.

**Goal.** The webinar aims to make spend under consumption pricing predictable. Its proposed method is a lightweight setup that a single admin can turn on the same day.

**The setup.** It has four parts:

- Model defaults
- Per-teammate spend visibility
- Natural language cost answers from Analytics Chat
- Usage and cost reporting through the Analytics API

**The three commitments.** Under the heading "Spend without surprises," the webinar teaches three commitments for keeping consumption pricing predictable. They are framed for an organization that has one admin and no finops function.

**Product news.** Under the heading "Catch the newest features," the session covers what had just shipped for cost management and what was coming next. Anthropic says this material comes "straight from the product team."